**Adding polish through motion and response**

Headings that fade in on scroll, project cards that react to hovering, and elements that answer a visitor's actions give a site refinement. A person can request them in plain language, for example: "Nothing flashy, just refined interactions that show attention to detail." These effects are coded animations and interactions, and Claude builds them into the webpage by writing the HTML, CSS and JavaScript itself.